Two Claude Enterprise organizations can face different setup work before managing member spend limits through the API. The one on a usage-based plan skips the extra step entirely, while the one on a seat-based plan has to enable a setting first. That setting is usage credits, and switching it on is required for seat-based Enterprise plans that want to use the Spend Limits API.